Enterprise Frontier Safeguards (EFS) can be offered by an organization to its end customers, the customers who use Claude through its product or platform. The organization accepts the EFS terms and offers EFS to them. This is one of the paths connected with user profiles on the Claude API, the feature that lets Anthropic tell each end customer's traffic apart.